PitchBook Premium offers five analysis tools in Claude, and each has a name that ends in `_analysis`:

```
pitchbook_get_news_analysis
pitchbook_get_call_transcripts_analysis
pitchbook_get_private_market_reports_analysis
pitchbook_get_public_market_reports_analysis
pitchbook_get_help_center_analysis
```

As their names show, the subjects are news, call transcripts, private market reports, public market reports and the help center. They are part of the 23 tools on PitchBook's Claude marketplace listing.